**How to handle a refused wrap when embedding Anthropic Sandbox Runtime on Linux**

Programs that use Anthropic Sandbox Runtime (srt, the npm package `@anthropic-ai/sandbox-runtime`) as a library first wrap a command, which builds a `bubblewrap` profile of mounts, and then run the resulting string. The wrap can be refused.

1. **Catch the right class.** Wrap-time profile refusals arrive as a `LinuxSandboxProfileError`, which the package root exports.
2. **Branch on `.code`.** That property holds a `LinuxSandboxProfileErrorCode`; use it instead of the message. The errors say that the configuration expands to a profile this host cannot run, with two exceptions: `command_too_long` and `nul_in_path` also fire on what your own program passed in.
3. **Skip cleanup for the failed wrap.** It has already released what it held. Calling `cleanupAfterCommand()` for it makes a sandbox that is still running lose its mount points.
4. **Check the host if the profile was over-long.** A profile too big for the command line goes into an unnamed `O_TMPFILE` file, which requires `os.tmpdir()` or, failing that, `/dev/shm` to accept one, plus a readable `/proc/self/fd`. No named-file fallback exists.
5. **Count repositories if the argument limit was hit.** The mandatory deny paths, which srt write-protects automatically, count toward bubblewrap's 9000 arguments though no configuration list holds them. Each git repository directly inside a writable working directory takes four mounts (hooks, config and the two directories above them), so some 730 reach the limit alone. The error reports how many arguments are theirs. Run from a directory with fewer repositories or name fewer in `allowWrite`; lowering `mandatoryDenySearchDepth` leaves the deeper ones unprotected.

After a successful wrap of a large profile, run the string while the wrapping process is alive and before `cleanupAfterCommand()`, because that call releases the profile.